**Which environment list accepts the tool entry `docs.example.com`?**

Of three candidate host lists for a `limited` networking cloud environment in Claude Managed Agents (beta header `managed-agents-2026-04-01`), two accept a web tool entry of `docs.example.com`. `["docs.example.com"]` works because it names the exact host, and `["*.example.com"]` works because of its wildcard prefix. `["example.com"]` fails. That can surprise developers used to the domain lists on `web_search` and `web_fetch`, where an entry includes its subdomains. The stricter rule, a single exact host unless the entry begins with `*.`, belongs to `allowed_hosts`.